**Workflow automation through conversation: CodeWords**

CodeWords is an AI workflow automation platform that lets people without technical training create automations by chatting with an AI. It is built on the Claude Platform by Agemo, a small software company based in Europe. Its users are non-technical professionals in operations, marketing and administrative roles at startups and small businesses, along with solopreneurs and freelancers.

Anthropic's case study of CodeWords describes workflow automation as a field that stayed technical despite decades of attempts to simplify it. Traditional platforms, the study says, force users to think like programmers, mapping out logic flows and error handling by hand. Operations teams, marketers and small business owners often end up choosing between an expensive technical hire and giving up on automation. Visual tools have not removed the obstacle, according to Agemo co-founder Aymeric Zhuo: "Automation still requires a technical mindset and has a high barrier to entry even with visual no-code builders."

CodeWords replaces manual mapping with a conversation. The user describes the desired automation in plain language. The platform then interprets the request, generates the code that the automation needs and deploys it, and all of these steps happen through the chat. To work out what the user wants to build, CodeWords pairs Claude's code generation with what the case study calls surrounding context intelligence. Code is still produced, but the system generates it, and the marketer or freelancer who asked for the automation supplies the description.